Plan mode in Claude Code shows exactly which files will be touched before any edit is made. It is reached with Shift+Tab: press the key combination until "plan" appears. Because the intended changes are laid out ahead of time, an engineer can feel comfortable using Claude Code on shared code, and it is a useful feature to show colleagues who are new to the tool.